The per-product slices in a pie chart of Claude spending no longer add up to the unfiltered total. The developer, who maintains budget tooling for a hotel group on Claude Enterprise, filters the cost report to a fixed list of products written months ago.

The missing slice is probably Chat and Cowork unified, which brings Cowork's features into claude.ai chat. The Claude Enterprise Analytics API reports most of its activity under the product value `chat_cowork_unified`, and not under `chat` or `cowork`. Cost and usage reports filtered by product leave that usage out unless `products[]` includes the value. List parameters are repeated in bracket notation, so the filter becomes:

```
products[]=chat&products[]=cowork&products[]=chat_cowork_unified
```

Some activity from these users can still appear under chat or Cowork. The cost and usage report endpoints are legacy and remain supported, while new integrations should use the Usage and Cost Analytics API.